Popcorn's listing in the Claude marketplace gives four example prompts under "Try asking" to show how the phone-calling plugin can be used:

- "Call Sky Tours in Rio and ask in Portuguese if we can move our booking to Tuesday."
- "Call the camera shop in Tokyo when it opens and ask if they have the lens in stock."
- "Call these three restaurants and see who has a table for six on Friday."
- "Who called while I was on my flight, and what did they need?"